**We skipped the `fallbacks` parameter on our Fable calls because it looked optional. What do we lose?**

It is optional, and skipping it means that a refused request simply stops. Refusal fallbacks on the Claude API are opt-in, so nothing rescues a declined request to Claude Fable 5.2 (`claude-fable-5-2`) unless you ask for it. The recommended practice is to include the server-side `fallbacks` parameter by default in code that calls this model. With it, a policy decline gets re-run on the fallback model you name.

The feature is in beta; send `betas=["server-side-fallback-2026-07-01"]` along with it. The Batches API rejects the parameter. It is unavailable on Amazon Bedrock, Vertex AI and Microsoft Foundry, and it isn't listed for Claude Platform on AWS. On those platforms, register the Python SDK's client-side `BetaRefusalFallbackMiddleware` on the client instead.